# Code review: flags for a Claude Code self-hosted runner

**Context.** The pull request sets flags for runners, the processes that execute Claude Code cloud sessions in a self-hosted environment (public beta on Team and Enterprise plans). The team's platform stops hosts with `SIGTERM` and allows enough time to drain. Both developers and a Claude Tag agent use the environment.

```
--capacity 4
--drain-grace-sec 300
--retire-at <epoch-seconds>
```

**On `--drain-grace-sec 300`.** A runner is locked to the owner of its first session. With this value, it spends 300 seconds after its sessions finish polling only that owner's queue before it exits. At the default of `0` it exits as soon as active sessions finish, and an orchestrator such as Kubernetes can restart it with a fresh disk for any owner. That exit-and-restart lifecycle is what isolates each owner's checked-out code without the runner deleting disk state between owners. Is the extra wait intentional?

**On `--capacity 4`.** Please confirm you expect this behavior for Claude Tag. A user-started session belongs to that user's account, but a Claude Tag channel session belongs to the agent that started it, whoever wrote the Slack message. A runner locked to the agent serves sessions from different people when `--capacity` is above one or `--drain-grace-sec` is positive. This configuration meets both conditions.

**On `--retire-at`.** This line can go. A kill that delivers `SIGTERM` needs no retire time, because the runner drains. If we want it to keep serving the sessions it already holds after the signal, the flag for that is `--defer-shutdown-max-min`. `--retire-at` is for hosts destroyed at a known time without a signal or with a grace period too short to drain.